Tomás is building a member directory screen with "Previous" and "Next" buttons for his logistics company's Anthropic organization. His first draft tracks page numbers, and he cannot work out where to send them.

The Claude API's beta List Users endpoint, `GET /v1/organizations/users`, pages with cursors. A cursor is the ID of an object that marks a position in the list. Passing an ID as `after_id` returns the page of results immediately after that object. Passing an ID as `before_id` returns the page immediately before it.

```bash
curl "https://api.anthropic.com/v1/organizations/users?after_id=user_01WxYzAbCdEfGhJkMnPqRsTu" \
    -H 'anthropic-version: 2026-10-21' \
    -H "Authorization: Bearer $ANTHROPIC_API_KEY"
```

For Tomás, "Next" sends `after_id` and "Previous" sends `before_id`. Both parameters are optional, and the IDs to use come from the response he is already showing, in its `last_id` and `first_id` fields.